A marketplace analyst has to look up details for a huge catalogue of product listings. At that volume, the price of each lookup matters as much as its accuracy, and he is weighing Sonnet 4.6 against something cheaper.

One option is the advisor strategy, in which a small executor model runs the task and consults a larger advisor model when stuck. In the evaluation Anthropic reported on April 9, 2026, alongside its BrowseComp results, Haiku 4.5 with an Opus 4.6 advisor trailed Sonnet 4.6 solo by 29% in score but cost 85% less per task.

The pairing is more expensive than Haiku 4.5 alone, because the advisor adds cost. The combined price was still a fraction of Sonnet's, so Anthropic considers it a strong option for high-volume tasks that need a balance of intelligence and cost.